A community forum uses Claude Haiku 5.5 to summarize long discussion threads. Occasionally a summary never appears, and the client crashes because it assumes that every response is a finished summary. The system prompt, carried over from Claude Haiku 4.5, also says "write out your reasoning before the summary."

Safety classifiers can decline a request to Claude Haiku 5.5, which is new compared with Claude Haiku 4.5. The Claude API signals a declined request with:

```
stop_reason: "refusal"
```

The client has to check for this value and handle it, for example by showing a notice in place of the summary. Server-side fallback isn't available for Claude Haiku 5.5, so that handling belongs in the forum's own code. The developer should also remove the prompt line about writing out reasoning, along with any similar instructions.